Two siblings run a small translation bureau from one shared desktop computer. Each wants a separate chat bot tied to a coding session, with a separate list of people allowed to message it.

The Telegram plugin for Claude Code supports multiple bots on one machine, with different tokens and separate allowlists. A token is the string that BotFather issues for a bot, and an allowlist names the users who are allowed in. The setting that keeps the bots apart is `TELEGRAM_STATE_DIR`. The siblings point `TELEGRAM_STATE_DIR` at a different directory for each instance, one directory for the first bot and another for the second. Each instance of `telegram@claude-plugins-official` then runs with its own token and its own allowlist.